`hub.drain(name)` empties an agent's inbox and returns its waiting messages as text. In the Claude Cookbook multi-agent latency notebook (Python), a helper whose response ends with `end_turn` drains its inbox before finishing. Any messages that arrived while it worked become a new user message and the loop continues, so a redirect or follow-up from the lead is handled. Once truly finished, the helper's final text is posted to the lead as a "(final report)".

```python
mail = hub.drain(name) if report_to and resp.stop_reason == "end_turn" else ""
if mail:
    messages.append({"role": "user", "content": mail.lstrip()})
    continue
```